**Worked Example: Four Features at Once with Claude Code**

A developer has a Git-managed project and four tasks: update document tests, add logging, add note-taking tools, and add a subtract tool. The plan is to run four Claude Code instances, each in a Git worktree, meaning a complete copy of the codebase in a separate folder.

**Creating the workspaces.** The project's `.claude/commands` folder holds two custom slash command files, `create_worktree.md` and `merge_worktree.md`. The first creates a worktree with whatever name follows the command. Running `/project:create_worktree develop` produces a worktree named "develop", and `/project:create_worktree feature_a` produces one named "feature_a". The developer runs it four times:

```
/project:create_worktree feature_a
/project:create_worktree feature_b
/project:create_worktree feature_c
/project:create_worktree feature_d
```

**Working.** Four VS Code windows are now in use, all starting from the same project files. Every worktree corresponds to a separate branch, and a separate Claude Code instance runs in each one in total isolation:

- `feature_a`: update document tests
- `feature_b`: add logging
- `feature_c`: add note-taking tools
- `feature_d`: add a subtract tool

**Merging.** Once the features are complete and committed, the developer uses the merge command for each worktree. The prompt in `merge_worktree.md` has Claude Code change into the worktree directory, examine the latest commit, and change back to the root directory. It then merges the worktree branch and handles any merge conflicts, using commands such as `git status` to list them.

**Going beyond four.** Four is only the size of this example. The approach scales to as many parallel Claude Code instances as the developer can manage.